**Does attesting "Completed" do the same thing on every Security posture control? I'm reading results through Anthropic's Compliance API.**

No, the effect depends on the kind of control. On a manual control, a Completed attestation that is in effect appears in the `attestation` field and produces `status` `attested_completed` with `rating` `passed`.

An automatic control never shows a Completed attestation, so `attestation` is `null`. While that attestation is in effect, a passing check keeps the `status` it would give anyway, rated `passed`. A failing check comes back with `status` `failed` and `rating` `failed`, even where the check alone would have given `review`. The Security posture page displays Passed for that same control, so the page and the API differ there.